**The argument of `CompactBeforeNextTurn()`**

`CompactBeforeNextTurn()` on the Anthropic Go SDK's tool runner accepts an `anthropic.BetaCompactionConfigUnionParam`, the same config as the `Compaction` field of `BetaMessageNewParams`. The zero value means `{"type": "summarize"}`. Filling in `OfSummarize` with an `Instructions` string gives your own summarization instructions. The method needs the `compact-2026-09-04` beta, which the runner doesn't add for you.

```go
runner.CompactBeforeNextTurn(anthropic.BetaCompactionConfigUnionParam{
	OfSummarize: &anthropic.BetaSummarizeCompactionParam{
		Instructions: anthropic.String("Keep the page URLs found so far."),
	},
})
```